Volunteers at a food bank type notes about arriving donations, and a Python service turns each note into one shelf assignment. An empty-handed text reply stalls the intake line, and two assignments confuse it.

The Claude API covers this with forced tool use combined with parallel tool use turned off. Claude Opus 5 supports forced tool use, so `tool_choice` type `any` plus `disable_parallel_tool_use` makes it call exactly one tool. In the Python SDK:

```python
client = Anthropic()

response = client.messages.create(
    model="claude-opus-5",
    max_tokens=1024,
    tools=[
        {
            "name": "assign_shelf",
            "description": "Assign a donation to a shelf",
            "input_schema": {
                "type": "object",
                "properties": {"shelf": {"type": "string"}},
                "required": ["shelf"],
            },
        }
    ],
    tool_choice={"type": "any", "disable_parallel_tool_use": True},
    messages=[{"role": "user", "content": "One box of canned beans and rice."}],
)
print(response.content)
```

If the service later changes models, note that one without forced tool use answers `any` with a 400 error. Type `auto`, giving at most one call, is the option there.